**Questions and Answers: The Unity Plugin on the Claude Marketplace**

*Whose plugin is it, and which tool is it for?*
It is Unity's official plugin, and it is made for Claude Code. Its listing on the Claude marketplace is titled Unity and sits at claude.com/marketplace/plugins/unity.

*What does it contain?*
The plugin ships skills that the listing describes as curated. Game development, monetization, and performance optimization are the three purposes given for them.

*Does a developer have to load each skill by hand?*
No. The listing states: "Skills load automatically when you work on a Unity project in Claude Code." Working on a Unity project in Claude Code is the condition for that automatic loading.

*Which UI systems are covered?*
Two are named, uGUI and UI Toolkit. Both fall under the UI (user interface) topic in the plugin's stated coverage.

*Is anything included for selling items inside a game?*
In-app purchases are one of the covered subjects, and monetization is one of the three purposes that Unity's plugin lists for its skills.

*What else do the skills address?*
Beyond UI and in-app purchases, the coverage extends to 2D and tilemaps, localization, multiplayer, and Shader Graph. Counted together, that makes six named subjects for Unity's Claude Code plugin.